**One of our organizations shows Analytics API as off. Does that keep it out of our tenant-wide usage reports in Claude for Government?**

It depends on why it's off. Tenant usage keys (beta) read usage and estimated cost across a tenant's organizations. Unless the tenant has locked **Tenant usage keys** on, an organization is excluded when either of these holds on its own **Config** page:

- **Tenant usage keys** is saved as off.
- **Analytics API** is saved as off, the tenant hasn't locked it on, and **Tenant usage keys** isn't saved as on.

An **Analytics API** setting that is off merely by default, or off from the tenant, doesn't exclude the organization. So check whether the organization saved "off" on its own page.